**Q: How does a Claude Code PreToolUse script know which tool is being called, and how does it answer?**

A PreToolUse hook runs before a tool call and reads JSON from standard input. `.tool_name` is the tool, such as `mcp__deploy-prod__release`, and `.tool_input` holds the inputs Claude passes to it, such as `version` and `ticket`. In bash:

```bash
jq=/usr/bin/jq
input=$(cat)
tool=$("$jq" -r '.tool_name' <<<"$input")
version=$("$jq" -r '.tool_input.version' <<<"$input")
```

To answer, print a decision and exit 0. `permissionDecision` takes one of `allow`, `ask`, or `deny`:

```json
{
  "hookSpecificOutput": {
    "hookEventName": "PreToolUse",
    "permissionDecision": "ask",
    "permissionDecisionReason": "This ships 4f2c9e1 to staging. Approve only if you own this release."
  }
}
```

In a real gate, also handle a `jq` failure by exiting with code 2, which blocks the call.